**How airtight is the guarantee behind Claude's strict image setting? I'm thinking about edge cases like model fallback or unreadable dimensions.**

No image block that sets `"transformations": { "oversized_image": "error" }` reaches a Claude model resized. That holds in every mode of the server-side fallback feature, which is in beta: a marked image is never served resized there either.

The unreadable case fails closed. When the API can't determine a marked image's dimensions, it rejects the image rather than passing it through. Expect different wording for that rejection: it reports that the image's source dimensions could not be determined, not the usual message about the size the image would be downsized to. Error handling that matches on message text needs to cover both.